**Moving a Claude Sonnet 5.6 app from Microsoft Foundry to Amazon Bedrock**

*We run Claude Sonnet 5.6 on Microsoft Foundry and are adding Amazon Bedrock. I assume the model string carries over unchanged?*

It changes. Amazon Bedrock (bedrock-runtime) is the one platform where Claude Sonnet 5.6 has a longer ID, with a `global.anthropic.` prefix:

```text
global.anthropic.claude-sonnet-5-6
```

Microsoft Foundry uses the short form:

```text
claude-sonnet-5-6
```

That short form also applies on the Claude API, on Claude Platform on AWS, and on both variants of Claude Models on Google Cloud (Google managed and Anthropic managed). Take care with the two Amazon options: Claude Platform on AWS takes the short ID, and only bedrock-runtime takes the prefixed one.